**Q: I'm new to the commerce-agents repo. Where do things like the shopper's cart and remembered facts go in the prompt? And can the model just ask for a huge number of search results?**

In the anthropics/commerce-agents reference agents, per-request context (profile, cart, memory facts, page and store context) sits inside the same fence, the labeled wrapper, that holds third-party content. It goes in a system message placed after the user's message, and `build_dynamic_context` in each role's `prompt.py` builds it. Context blocks that come from the backend have their own cap.

As for result counts, the model can't exceed the limit: `clamp_limit` in `commerce_common/execution.py` clamps any count the model supplies to `max_search_results`.